Getting a shell on a runner while debugging the claude-quickstarts Cloudflare Containers demo is done with `wrangler containers ssh`, which depends on this line in `wrangler.toml`:

```toml
ssh = { enabled = true }
```

The README warns, "Turn it off for anything real." Runners use a `debian:12-slim` image with `rg`, `git`, `curl`, `jq` and an `ant` version fixed by `ARG ANT_VERSION`, running under the non-root `sandbox` user. The image is described in `container/Dockerfile`.